**Fallback credit under server-side fallback**

Fallback credit is automatic with server-side fallback, the Claude API beta (header `server-side-fallback-2026-07-01`) that retries a refused request on another model. The API applies it, so the developer has no step to take. To see it, open `usage.iterations` and look at the entry for the fallback attempt, where it shows as cache reads in place of cache writes. The amount can be zero, and a turn served by sticky routing, which skips the first model, gets none.